Eight supplier quotes arrive for every order at a restaurant-equipment reseller. To read them in parallel, the developer wrote a loop that creates "Quote reader 1" through "Quote reader 8", all with identical prompts.

With Claude Managed Agents (beta), one definition does the job. A coordinator can spawn each agent on its roster many times, and every copy gets its own thread with a fresh context window. The ceiling is 25 child threads per session, idle ones included. A Python SDK version, where `quote_reader` was created once:

```python
lead = client.beta.agents.create(
    name="Purchasing lead",
    model="claude-opus-5-6",
    system="Spawn one Quote reader per quote file, in parallel. For hundreds of quotes, start a workflow run instead.",
    multiagent={"type": "multiagent_20261001",
                "subagents": {"type": "enabled", "predefined_agents": [quote_reader.id]},
                "workflows": {"type": "enabled", "predefined_agents": [quote_reader.id]}},
)
```

The single entry uses one of the roster's 20 slots rather than eight. Its `description` can mention that spawning several copies is expected.